**A customer-owned storage bucket of ours shows `draining`. What is that, and can I drop it from my webhook handling?**

Keep handling it. The `draining` status marks a bucket that your Claude workspaces have stopped using, and Anthropic's daily check still includes such buckets. A draining bucket that fails the check can trigger `external_storage.failed`, and passing a later check can trigger `external_storage.recovered`.

Both events reach you only if your organization has organization webhooks, a beta feature on the Claude API. An organization with HIPAA readiness enabled can't use them. Otherwise, an organization that can use customer-managed encryption keys already has them. Any other organization, including one with only customer-owned storage, requests access from its Anthropic account team.